`user.interrupt` is the event that re-queues failed work in a self-hosted Claude Managed Agents session. It applies when the session is idle with `stop_reason.type` `requires_action` but has no pending tool confirmation or custom tool call, which indicates that the worker failed its claimed work item. The client should not `continue` forever in that state. Surface the failure, fix the worker host, and then send the interrupt, shown here with the TypeScript SDK's beta namespace:

```ts
await client.beta.sessions.events.send(session.id, {
  events: [{ type: 'user.interrupt' }],
})
```